`CLAUDE_CODE_MESSAGING_TOKEN` is the environment variable in which Claude Code exports a token for a session's inbox socket, the local endpoint where cross-session messages arrive. A script posting to its own session's socket can send the token in an auth line. If this token gets pasted or uploaded somewhere by accident, revoke it by restarting the computer that Claude Code runs on. Quitting Claude Code does not reliably revoke it, because sessions can keep running in the background and the token can still work after you exit.